After an incident, someone has to produce the skeleton of a postmortem, and an agent can draft it. In the Agent SDK workshop (anthropics/agent-sdk-workshop), that task is matched with the `researcher` and `writer` sub-agents and with the `ops`, `knowledge` and `memory` tool categories, all three of which are already in the tool library. The name given to this idea is Postmortem assistant.